**Read-only root volume: adapting the worker setup**

A read-only root volume rules out the Linux-style `/workspace` path on macOS, so a Mac that executes tool calls for Claude Managed Agents self-hosted sandboxes (beta) needs a folder under the home directory. When skills are part of the agent, its system prompt should include that folder's full path. The folder in this example is `~/workspace`, handed to the `ant` worker through `--workdir`:

```bash
mkdir -p ~/workspace
echo ~/workspace   # full path for the system prompt
ant beta:worker poll --workdir ~/workspace
```